**Q: Hi! First week managing our self-hosted Claude Managed Agents install. Which config line gives agents `web_search` and `web_fetch`, and is there anything to check first?**

Check first that your inference provider supports the web tools you need. If a model gateway sits in the path, have its owner confirm that it forwards both tool definitions unchanged. Then add this to the server's YAML settings file:

```yaml
web_tools:
  enabled: true
```

Editing the file is followed by one more step: apply the change. Be aware of what this opens up. Search queries and fetched URLs can carry session text to the search service your provider uses and to the sites that agents read.